To speed the transfer of insights across an organization, Anthropic advises creating structured occasions for different functions to learn from one another's AI pilots. Such gatherings should feature live demos of what AI can do, comparisons of work processes before and after, and open conversation about the challenges teams met and the solutions they found. The example format in Anthropic's Enterprise AI Transformation Guide is a monthly "AI Showcase."